Amara's team has one hard requirement: a particular check must run before any file is edited. She wrote it in capital letters inside a Claude Code skill, a `SKILL.md` file of instructions. Claude obeyed in its first response and skipped the check later in the session.

A rule that must hold every time belongs in a hook. Claude Code runs a hook when its event occurs, such as before a file edit, whether or not Claude is following the skill. That independence makes it the right fix when Claude has skipped a mandatory rule.

She can define the hook in a settings file or, if the team distributes a plugin, in the plugin's `hooks/hooks.json`. Amara moves the check out of the skill and into a hook in a settings file, leaving judgment-based guidance in `SKILL.md`.